Costs are climbing at a company that sells appliance-repair guidance. Its live chat resends the same long manual with every question, and attempts to reuse that repeated text seem to have no effect. A separate job summarizes old repair tickets that nobody needs immediately.

For the chat, the relevant Messages API feature is prompt caching, and the `claude-api` skill (an Agent Skill bundled with Claude Code) covers three parts of it: prefix-stability design, breakpoint placement, and a silent-invalidator audit, which looks for things that break the cache unnoticed.

For the ticket summaries, the skill covers offline batch processing, which runs at 50 percent cost.

```text
/claude-api audit this chat code for silent cache invalidators, then move the ticket summaries to batch processing
```

Tuning prompt caching or batch in a file also activates the skill automatically.